Sales reps keep complaining about their calls, so Aiko, a network engineer, wants to pull per-call data from Zoom Phone into her monitoring screen. She needs to know whether the Dashboard endpoints call for any permission to write, update or delete.

None of them does. The granular scopes reference in the partner-built Zoom plugin (anthropics/knowledge-work-plugins) maps endpoints to OAuth scopes, the permission strings an app requests. According to it, every Zoom Phone Dashboard endpoint uses a scope beginning with `phone:read:`, and each is listed in an `:admin` and a `:master` variant. "Get call QoS" is one example:

```
phone:read:call_qos:admin
phone:read:call_qos:master
```

The other Dashboard endpoints, such as "List call logs" and "List tracked locations", follow the same read-only form. Aiko's monitoring app needs the specific read scope for each endpoint it calls.